An administrator is filling in a comparison chart of Claude tools. Two cells are blank for the Google Docs sidebar: whether it can run with nothing stored afterward, and whether health records may go through it.

Both answers are no for Claude for Google Workspace, the beta extension for Docs, Sheets, and Slides. Zero Data Retention (ZDR) is not available. Standard retention applies: inputs and outputs are deleted within 30 days, apart from the exceptions in the help article "How long do you store my organization's data?". Because third-party inference (Amazon Bedrock, Google Cloud Vertex AI, Azure AI Foundry, or an LLM gateway) is unsupported, no zero-retention deployment path exists today. HIPAA-ready organizations are not covered either, and the extension must not be used with protected health information.